The Claude Console shows a Claude API customer two pieces of information about their capacity: their usage tier and their current rate limits. The tier displayed there is assigned automatically. The Console is also the place to request higher limits, which becomes possible when the customer is using at least 50% of the limits they have now.